**Retry** is the option an Owner selects to get a failed session going again in a Claude Code self-hosted environment (public beta, Team and Enterprise plans) after a startup failure tied to the Anthropic git proxy. Two things come before it: fixing the cause, and restarting the runners that failed the sessions. As an alternative to the Owner's action, each session's creator can send a message in their own session.